**Q: What's in the selection record, and what timestamp does it use if the session clock is off?**

In Claude for Manufacturing's `supplier-quote-request` skill, the selection record documents the buyer's sourcing decision: who decided, when, which bids were on screen, and which suppliers had not responded. The full record is saved, and it is also shown in the reply as a short summary table that includes `decided_by` and `decided_at` under those names. Normally `decided_at` is the current time with its zone. When the buyer has given a date that the session clock disagrees with, the skill has Claude use the buyer's date and say that the time of day is not known.